**Glossary cards: four terms in Workload Identity Federation on Claude Platform**

These cards cover terms used when Workload Identity Federation (WIF) resources are managed through the Claude Admin API.

**Federation issuer.** This record registers an OIDC identity provider with your organization, and its ID starts with `fdis_`. A create request supplies a `name`, an `issuer_url`, and a `jwks` value.

**`jwks`.** This issuer field controls how Anthropic obtains the provider's signing keys. It is a discriminated union, so its `type` decides what else the object holds:

- `{"type": "discovery"}` suits a provider that serves `/.well-known/openid-configuration` at its issuer URL.
- `{"type": "explicit_url", "url": "..."}` names a JWKS endpoint directly.
- `{"type": "inline", "keys": [...]}` uploads the key set itself, for a provider that the public internet cannot reach.

**Service account.** A federated token acts as this non-human identity, whose ID starts with `svac_`. Create one with a `name` and with `organization_role` set to `developer`. The create endpoint answers with the new account:

```json
{
  "id": "svac_...",
  "name": "inference-worker",
  "organization_role": "developer",
  "created_at": "...",
  "type": "service_account",
  "...": "..."
}
```

**`org:admin` access token.** This OAuth bearer token is the credential for the service-account, issuer, and rule endpoints under `https://api.anthropic.com/v1/organizations/`. Each request carries the token together with the API version header. Anthropic grants the scope only to users and service accounts that have the admin role. Other Admin API examples send an Admin API key in `x-api-key`, but these endpoints do not accept such keys. A token from your own login acts as a user. A federated token acts as a service account and cannot perform every operation.